**Reviewing a colleague's MCP client. What should I look for around connection handling and security?**

For connections, a Model Context Protocol (MCP) client should keep the server connection open for as long as it needs the server, always close it afterwards, and handle server disconnections. A `finally` block suits the close. The TypeScript client in the "Build an MCP client" tutorial uses one in `main()`, where `cleanup()` closes the connection:

```typescript
} finally {
  await mcpClient.cleanup();
  process.exit(0);
}
```

For security, check three things. API keys should be stored securely in a `.env` file, responses from the server should be validated, and tool permissions should be treated with caution.